**Q: What do I need installed to use srt's MXC backend on Windows? Our app might run on Bun, and we may bundle dependencies ourselves.**

The experimental MXC backend of the Anthropic Sandbox Runtime (srt) works through the `@microsoft/mxc-sdk` package. That package is an optional peer dependency that needs Node 24 or later, and you install it yourself.

If your application bundles the SDK, pass it to `initialize()` as the `windowsMxcSdk` option, which is an object with the SDK's `probe()` and `spawn()`. The package is then not resolved.

For runtimes, Node 24 works with this backend. Bun is conditional: it needs a build whose `fs` streams accept `windowsHandle`.